The owner of a neighborhood bakery, Mei, hesitates to connect her shop's mailbox to an assistant because she assumes that she would have to hand over her login. She asks her nephew whether Claude would end up holding her password. For her Titan business email account, the answer is in the Titan Email plugin's listing in the Claude marketplace. The plugin connects Claude to the account through an integration called Titan MCP, and Titan MCP uses OAuth 2.0. The listing states that "Claude never receives your Titan password." Mei also keeps control over what the connection does afterward, because she can set each tool to Always allow, Needs approval, or Blocked in Claude's connector settings.